**The Claude for Government Web import**

The Claude for Government Web import copies a user's own conversations and projects from the retired web app into Claude Desktop. It works per person: each user runs it themselves. The user's Claude Desktop must be up to date before the import is run. The import covers the user's own work, and it doesn't bring over roles or administrative settings from the web app.